# Postmortem: three failed runs of a Claude Academy sync job

This review follows an example nightly job that reads enrollments (records of members' participation in Claude Academy courses) from the Admin API endpoint `GET /v1/organizations/academy/enrollments`. It failed three nights in a row. Each failure arrived in the standard Claude API error format.

**Night one: 401.** The key had been cut short when it was pasted into the job's configuration, so only part of it was sent. A 401 from this endpoint has other causes that the team ruled out: the key was disabled or deleted, or it isn't an Enterprise Admin API key. Console Admin API keys and Developer API keys don't work here. The remedy in every case is to send the whole of an active Enterprise Admin API key.

**Night two: 404.** The replacement key belonged to the parent organization, which can't list enrollments. The team replaced it with a key created in claude.ai in the organization whose enrollments the job needed. An organization with HIPAA readiness enabled receives an identical 404, so the team checked that cause too and confirmed that it didn't apply.

**Night three: 429.** To catch up, the job sent many requests in parallel, and the organization exceeded a limit. The enrollments endpoint has a limit of its own in addition to the Admin API's rate limit.

**Changes made**

1. The job now sends one request at a time.
2. After a 429, it waits for the number of seconds in the `retry-after` header and then tries again.
3. Its 404 alert names both causes: a parent organization's key and HIPAA readiness.